**Q: I added a route for a new MCP server to our Helm install of the MCP tunnel. The host and port are right, but the proxy says `upstream connection failed`. Isn't a route all it needs?**

A route isn't enough when the Helm chart's egress policy is on. For MCP tunnels in Claude Enterprise, that policy also needs the server in `networkPolicy.egress.mcpServers`, a top-level chart value. A missing entry is one thing to check for both `upstream connection failed` and `DNS lookup failed`.

Add the server to that list and apply the change. If the list is currently empty, put your other MCP servers in at the same time, since the first entry ends the default rule that allows all pods in the release's namespace.